A busy executive reading the opening slide of a company profile is the audience behind the "30-second comprehension test" that Anthropic's fsi-strip-profile skill sets for that page. The slide has four quadrants filling the vertical space between y=0.6 and y=7.2 inches, topped by a title giving the company name and ticker, such as `Tesla, Inc. (TSLA)`. The skill, found in the investment-banking plugin of the anthropics/financial-services GitHub repository, places that title with PptxGenJS at these coordinates:

```javascript
slide.addText('Tesla, Inc. (TSLA)', { x: 0.3, y: 0.2, w: 9.4, h: 0.35, fontSize: 18, bold: true });
```